If a Claude Managed Agents webhook endpoint gets no deliveries and nothing reports a problem, compare two settings. One is the workspace picker on the Console's Webhooks page. The other is the workspace of the credentials that create the sessions: the Workspace column on the API key, or the workspace chosen through `ant auth login`. Anthropic's Slack quickstart says they must be the same, since events reach an endpoint only from sessions in the workspace where it was registered. In its words, Anthropic webhooks are workspace-scoped.